**Showing Claude the outcome of a click right away**

To let Claude see what an action did without an additional `screenshot` call, capture the page afterward and send the picture with that action's result. A `left_click` result, for instance, can hold its text acknowledgment plus the capture. Tab-management calls (`new_tab`, `switch_tab`, `close_tab`, `list_tabs`) are the one group where this isn't permitted. In the Claude API's browser use tool, the attached capture takes the form of an `image` content block.